"What's new in Claude Managed Agents" is a blog post at claude.com/blog/whats-new-in-claude-managed-agents. The examples bank of Anthropic's launch-your-agent skill for Claude Code lists it as a reference and describes it as the June 2026 announcement of two features: scheduled deployments, which run an agent on a clock, and env-var vault credentials.